**Stored history passed to a second code path**

Imagine one part of an application that sets `fallbacks` and saves the assistant turns, and another part that replays those turns to the Claude API without asking for any fallback. If a saved turn includes a `fallback` block, the marker of a handover between models, the second path can't send it on a plain request. The API takes that block only with a `server-side-fallback` beta, for example `server-side-fallback-2026-07-01`, whether or not `fallbacks` is set.